Each way that a search by the tool search tool can fail in the Claude API maps to a value in the result's `error_code` field. A broken regex, or one longer than 200 characters, yields `invalid_tool_input`. Going over the rate limit on tool search operations yields `too_many_requests`. A search that timed out, or couldn't reach an available service, yields `unavailable`. Handlers shouldn't wait for `execution_time_exceeded` to spot a timeout: the API defines that code, yet tool search never sends it.